**Our agent on a self-hosted Claude Managed Agents server has been paused for a long while during an investigation. What should I do about sandboxes and files before I bring it back?**

Two jobs come before the unpause request. First, stop every sandbox that you suspect. One that is still running can get its Git access and gateway access back.

Second, protect the `/workspace` files. Idle time can keep accumulating during a pause, and a session that has passed its idle limit can lose `/workspace` shortly after the unpause. An administrator resets the idle time with an update request that changes nothing. Wait for `paused`, then send it just before unpausing. In Python:

```python
client = Anthropic()

for session in client.beta.sessions.list(
    agent_id="agent_local_011CYm1BLqPXpQRk5khsSXrs", statuses=["idle"]
):
    print(session.id, client.beta.sessions.update(session.id).updated_at)
```